A template whose Income Statement, Balance Sheet and Cash Flow Statement are empty or only partly filled needs data entered and the three statements properly linked. Anthropic's anthropics/financial-services repository on GitHub has a skill for that job. A request to fill in, complete or populate such a template triggers it. The skill is named 3-statement-model, and its path is `plugins/agent-plugins/model-builder/skills/3-statement-model/SKILL.md`.